`messages.extend` is how a Python SDK script for the Claude API continues a conversation after parallel tool calls. It adds the assistant turn (`response.content`) and one user message whose content is `tool_results`, the list of all results. A second `client.messages.create` call passes the updated `messages` with the same `tools`, and the answer is read from the first text block.

```python
messages.extend(
    [
        {"role": "assistant", "content": response.content},
        {"role": "user", "content": tool_results},
    ]
)

final_response = client.messages.create(
    model="claude-opus-5-6", max_tokens=1024, messages=messages, tools=tools
)

final_text = next(
    block.text for block in final_response.content if block.type == "text"
)
```